# Scenario: one pull request in a Manual repository

Priya maintains a GitHub repository where the Code Review service, which has Claude review pull requests, is set to **Manual**. She has write permission and an open pull request.

**Monday.** She wants a single look at her branch and posts a top-level comment:

```text
@claude review please look at the retry logic
```

The trailing text is allowed because the command opens the comment on one line. A **Claude Code Review** check run appears as **Code review queued...**, then **Code review in progress...**, which tells her the request was accepted and has started. `@claude review once` would have done the same: one review and no subscription to push-triggered reviews.

**Tuesday.** The pull request becomes high priority, and she wants each push reviewed. She types `@claude review alwys`. Because of the misspelling, Claude reads a plain `@claude review` and starts a single review. That review is running on her latest commit, so she waits for it to finish and then posts `@Claude Review Always`. Capitalization is irrelevant, so a review starts and the pull request is now subscribed.

**Wednesday.** A series of small pushes is coming, and she no longer wants each to start a review. She comments `@claude review stop`. Claude replies with a comment instead of a check run. The review triggered by her last push keeps running, since this command neither cancels a review nor starts one. `@claude review off` and `@claude review pause` are equivalents, and all three fit subscribed pull requests in **Manual** or **Once after PR creation** repositories. Had she put `stop` on a second line, the comment would have started another single review.

**Thursday.** With the work finished, she comments `@claude review` for one last pass.